**Timeline: one wrapped command in Anthropic Sandbox Runtime on Linux**

Anthropic Sandbox Runtime (srt) runs a command by wrapping it in a `bubblewrap` invocation whose profile lists the mounts. The stages below follow one command.

**At the wrap.** srt expands the configuration into mounts. Even a wrap with no write restrictions can carry some: with `filesystem.disabled` and credential masks still in force, or a library caller passing no write config while a `denyRead` entry or mask seeds a pin (a directory made a mountpoint so that it cannot be renamed or removed), the whole tree is bound writable. It then gets the same pins, top-level covers and `EXDEV` boundary between top-level directories as `allowWrite: ["/"]`.

**If the wrap throws.** Everything it held is already released. The caller must not call `cleanupAfterCommand()` for it, or a sandbox still running loses its mount points.

**Between wrap and execution.** A profile too large for the command line waits in an unnamed `O_TMPFILE` file. Having no name, it cannot be swapped by a sandboxed command, by another same-user sandbox with tmpdir writable, or by renaming a directory above `TMPDIR`. Sandboxes that srt starts have their own PID namespace and a fresh `/proc`, so `/proc/<wrapping pid>` is unreachable to them. An unsandboxed process of the same user can read the pending profile, but it can already read the wrapping process's memory.

**While the command runs.** Mandatory deny paths, which srt always write-protects, are blocked even if absent. bubblewrap covers such a path with a read-only `/dev/null`, or mounts an empty read-only directory at the first missing intermediate component. macOS covers existing and new files with glob patterns instead.

**At cleanup.** `cleanupAfterCommand()` removes those host mount points and releases the profile.